Without the ability to inject reminders mid-turn, a developer can still reduce silence from Claude Fable 5.2 during long runs of tool calls. Whether the limit is in the harness or in a platform that has no mid-conversation system messages, the alternative is one sentence added to the system prompt of new conversations, which removed most long silent stretches on workflow automation tasks in Anthropic's testing:

```text
Every few tool calls, give the user a one-line update on where things stand.
```